`C3646: 'GetAudioJoinType': unknown override specifier` and "use of undefined type `YUVRawDataI420`" are compiler errors listed in the Zoom plugin's troubleshooting checklist for the Zoom Meeting SDK for Windows. Among the items to check for this group of errors, the checklist says to include `meeting_audio_interface.h` before `meeting_participants_ctrl_interface.h`. It also says that code using raw video data needs `zoom_sdk_raw_data_def.h`. The plugin is published in Anthropic's knowledge-work-plugins repository.